A game studio hired two developers. Sam began a Claude Academy course in a previous employer's Claude organization and finished it after joining. Nadia took hers on a personal Claude account. The studio's Admin sees neither course in the completion list.

Claude Academy Org reports leave out both, for different reasons. A course first added in another organization doesn't appear, even if the learner finishes it after joining yours, which explains Sam's gap. A course first added on a personal Claude account doesn't appear until the learner moves it to the organization.

Nadia can do that if her personal account uses the same email address as her company sign-in. Signed in with the studio's organization, she moves it from Your learning or the course's page. Courses can't move between Claude accounts with different email addresses. A moved course keeps its original dates.